**Resource-management practices for the Rust MCP client**

Resource management in the Rust client of the Model Context Protocol (MCP) "Build an MCP client" tutorial follows three rules. Always cancel the MCP session during cleanup. Make sure cleanup runs even when connecting or the chat loop fails. Avoid starting a second server while a session is active. The client's `cleanup` method cancels the session like this:

```rust
async fn cleanup(&mut self) -> Result<()> {
    if let Some(session) = self.session.take() {
        let _ = session.cancel().await;
    }
    Ok(())
}
```